**Haiku for test data generation**

Haiku is the example of a faster Claude model that Claude Academy's "Building with the Claude API" course recommends for one step of prompt evaluation: generating the test data. Test data here means the evaluation dataset, the inputs that are later fed into the prompt being measured. The course describes this generation step as a perfect opportunity to use a faster model like Haiku instead of the full Claude model.